**Does the Field monitor deployment really allow $500 of spending?**

I saw `amount: "500"` next to `currency: USD` and nearly closed the file. That seems steep for a blog digest.

**Answer:** The figure means $5, because the amount is expressed in cents. A Claude Managed Agents deployment, the configuration that runs an agent, limits spending with a `budget` block. The Field monitor quickstart's weekly deployment writes it this way:

```yaml
budget:
  type: limit
  max_list_cost:
    currency: USD
    amount: "500"
```

The block has `type: limit` and a nested `max_list_cost` object containing `currency` and `amount`. The amount is a string, so keep the quotation marks when you change it. For a $10 limit in USD, you would write `amount: "1000"`.